**How to Get Started with the Zoom Windows Meeting SDK**

The `zoom-meeting-sdk-windows` skill, part of the partner-built Zoom plugin in anthropics/knowledge-work-plugins, gives developers who are new to Zoom's C++ Meeting SDK for Windows a Quick Start Path. It recommends taking the seven steps in this order.

1. **Read the architecture pattern.** Begin with `concepts/sdk-architecture-pattern.md`, the document that the skill ranks as its most important. According to the skill, the formula in this file applies to every feature, and a developer who has understood it can build any feature from the SDK's `.h` files.
2. **Fix build errors.** `troubleshooting/build-errors.md` handles dependency problems among the SDK's headers and gives the order in which they must be included. It also covers MSBuild.
3. **Implement authentication.** `examples/authentication-pattern.md` contains complete working code for authenticating with a JWT token.
4. **Fix callback issues.** Read `troubleshooting/windows-message-loop.md`. The skill marks this step as critical, because the SDK's callbacks do not fire unless the application has a Windows message loop. Its comment on the problem is "This was the hardest issue to diagnose!"
5. **Implement virtual methods.** `references/interface-methods.md` has the complete lists of required methods.
6. **Capture video, if needed.** This step is optional and uses `examples/raw-video-capture.md`.
7. **Troubleshoot what remains.** `troubleshooting/common-issues.md` offers a quick diagnostic checklist, error code tables and an "If you see X, do Y" reference.